A copy of `axt-verify` covers exactly one organization's Access Transparency transparency log (beta). When the Compliance Access Key belongs to a parent organization, start a separate copy for every child organization, giving each one its own `--org` UUID and its own `--state` file, where the run saves its checkpoint and progress.

```bash
axt-verify --org <child A UUID> --state /var/lib/axt-verify/<child A UUID>.state run
axt-verify --org <child B UUID> --state /var/lib/axt-verify/<child B UUID>.state run
```